A platform team at a Claude Enterprise manufacturer runs two scripts at the top of each hour. One reads the audience rules for every company add-on, and the other makes different read calls about the same add-ons. Each was tuned as if it had the full request allowance to itself.

They draw on one allowance. List Plugin Installation Settings (`GET /v1/organizations/plugins/{plugin_id}/installation_settings`) has a rate limit of 300 requests per minute, and every Plugins API `GET` request and validation request counts toward that same 300.

The limit applies to the organization in which the key was created. For a key with no organization of its own, it applies to the parent organization. Issuing each script a separate key in the same organization therefore adds no capacity. The team should pace the two scripts so that their combined traffic stays within 300 requests per minute.